Grade level decides first and topic closeness second when one OpenSciEd lesson must be picked to inform a science lesson plan. Candidates come from the Learning Commons Knowledge Graph through `find_curriculum_lessons`, called with the resolved standard's `caseIdentifierUUID` and `author="OpenSciEd"`. The chosen lesson's `lessonIdentifier` then feeds the call for its activity materials:

```
find_materials_for_lesson(lessonIdentifier, materialSource=["activity"])
```

Claude follows this order under the `k12-lesson-plan-creation` skill of Anthropic's k12-teacher-skills repository.